**Schema question: I'm loading `admin_connector_request_resolved` events into a table. Which entity does `mcp_server_id` reference?**

It references the directory connector that the request was for. In the Admin API's Connectors API (in beta for Claude Enterprise organizations, unavailable with HIPAA readiness enabled), your organization's connectors each have an `id`, while requests and blocks refer to a directory connector. The `mcp_server_id` on this Activity Feed activity is not a connector's `id`, so a foreign key to your connectors table would be wrong. Allow for a second wrinkle as well: when the decision was made in claude.ai, the field can hold an older identifier. Don't let your loader assume that every value is a current ID.